**Recovering from a lost CA: the order of work on Docker Compose**

A Claude Enterprise MCP tunnel install stores a certificate authority (CA) and a server certificate for its proxy. On Docker Compose, setup writes both to `data/` and keeps a CA that it finds there. When a previously working install shows a fresh, setup-added CA under **Certificates** on the tunnel's claude.ai page, the stored CA has been lost. An Owner or Primary Owner makes that observation, and the operator responds by switching to the added CA.

The switch proceeds from serving, to checking, to revoking. The new certificate is served first. The new CA is then confirmed by its fingerprint and by a tool call through the tunnel. The old CA and the setup token are revoked last. This order matters because revoking a CA immediately breaks requests on any install that still uses it.

Serving starts on the first host, once an OpenSSL 3 check prints `OK` to show that the stored CA signed the stored server certificate. The operator then repeats this command in the deployment directory:

```bash
docker compose logs --since 1h mcp-proxy
```

The line to look for is `TLS certificate reloaded`, and it counts only if its time falls after the setup run. Two minutes is the limit for waiting; beyond that, the operator creates the proxy and tunnel client containers again. Where the install has added hosts, each one must receive a copy of the new certificate.

A research preview tunnel follows this sequence only on release 3.0.0 or later.